**Q: Claude made me a custom planner and a dashboard. I figured I'd type over the chart values and the planner the way I do in a doc. Is that how it works?**

Those changes go through Claude instead. A custom artifact is what Claude builds when your work fits none of the standard kinds, like a planner or a quiz. To change one, or to change a dashboard's charts and numbers, either ask Claude in the conversation or leave a comment with **Send to Claude** checked.

A dashboard's titles and captions you can fix yourself: turn on editing, retype the text and save. Dashboards come from Claude Data, which is available on paid plans (Pro, Max, Ultra, Team, Enterprise).